**Q: PHP developer here. I copied `maxTokens` of 4,096 from our Claude Opus 5.5 compaction code, and on Claude Opus 5.6 long chats often come back with no summary. Did I misname the setting?**

The name is right, but the value is too small. In Anthropic's testing of compaction, the beta feature that summarizes a long conversation, Claude Opus 5.6 wrote longer summaries than Claude Opus 5.5. At a limit of 4,096, it often returned no summary for a long conversation.

Raise the limit to at least 16,000. The setting is `max_tokens` in the Claude API, `maxTokens` in the PHP and Java SDKs, and `MaxTokens` in the C# and Go SDKs. At `xhigh` or `max` effort, use at least 64,000 and stream the response.